**Monday and Friday presets in business-pulse, compared**

The business-pulse skill in Anthropic's small-business plugin writes a one-page business snapshot, the pulse, and it can run on a schedule. Two presets exist, and the preset chosen decides the shape of the output.

| | Monday preset | Friday preset |
|---|---|---|
| Timing | Start of week | End of week |
| Form | Full pulse, forward-looking | Recap |
| Covers | What's coming and what needs attention | What moved, what closed, what slipped |

The two differ in direction. Monday's pulse looks ahead to the week that is starting, while Friday's looks back over the week that is ending.

They share a home, however. The skill states that "Scheduling is a property of this skill, not a reason for a separate command." Both presets belong to business-pulse itself.

Whichever cadence is in question, one rule governs how it is proposed. The skill tells Claude to offer a recurring cadence once, and to make that offer after a pulse the owner found useful. Claude is told not to ask twice.

How complete a pulse is depends on the owner's connectors, meaning the tools linked to Claude. Business-pulse works from whatever is connected and degrades gracefully. A single connector yields a partial pulse, and the full stack of connectors yields the full picture.